**Finance wants a comparison of fast mode across the Claude Opus line. What do I tell them about price and status for Opus 5, 5.5 and 5.6?**

| Model | Fast mode price | Status |
|---|---|---|
| Claude Opus 5.5 | $8 / $40 | No beta flag needed |
| Claude Opus 5 | $10 / $50 | Research preview on the first-party Claude API |
| Claude Opus 5.6 | None listed | No fast mode unless the Fast Mode docs page lists it |

Of the two priced models, Claude Opus 5.5 is the cheaper one and the simpler one to call. Claude Opus 5 additionally needs the beta `fast-mode-2026-02-01` in Messages API requests. Leave Claude Opus 5.6 out of the fast mode estimate until you have checked that page and found it there.